# Briefing: Points to Check in a Zoom Webhook Handler

**Subject:** the webhook events reference in the Zoom plugin, a partner-built Claude plugin in the GitHub repository anthropics/knowledge-work-plugins.

**Webinars have their own names.** Zoom event names take the form `resource.action`, and webinars are a resource separate from meetings. The reference lists five webinar events: `webinar.created`, `webinar.updated`, `webinar.deleted`, `webinar.started` and `webinar.ended`. A handler that matches only names beginning with `meeting.` will not match any of these five.

**Trash and deletion are two events.** When a recording is moved to the trash, the event is `recording.trashed`. The event `recording.deleted` carries a different meaning, which the reference gives as "Recording permanently deleted". A reviewer can check that the handler does not treat the two as the same outcome. The trashed action is listed only for recordings, and the meeting, user and webinar groups each have a deleted event alone.

**The details sit two levels down.** An event's `payload` field contains an `account_id` and an `object`. This is the payload portion of the reference's sample `meeting.started` event:

```json
{
  "account_id": "account_id",
  "object": {
    "id": "meeting_id",
    "topic": "Meeting Topic",
    "host_id": "host_user_id",
    "start_time": "2024-01-15T10:00:00Z"
  }
}
```

The account identifier sits beside `object`, while the meeting's `id`, `topic`, `host_id` and `start_time` sit inside it. Those four fields are shown for `meeting.started` only, and no sample is given for a webinar or recording event. For more on events, the reference links to Zoom's events reference at https://developers.zoom.us/docs/api/rest/reference/zoom-api/events/.